**Which audience goes on a token issued to a Managed Agents agent**

Suppose a Claude Managed Agents agent needs access to `https://mcp.example.com/mcp`. Anthropic posts a workload authorization grant (a signed JWT naming the agent and its organization) to your token endpoint, and all of your checks succeed. Your authorization server now issues a bearer token whose audience is limited to that MCP server URL. The value to use is the one in the request's `resource` parameter, shown here URL-encoded:

```http
resource=https%3A%2F%2Fmcp.example.com%2Fmcp
```

This flow is a beta feature that Anthropic enables on request.